**`memory_sync_interval=None`**

`memory_sync_interval=None` turns off memory support completely on a Python `EnvironmentWorker` in self-hosted Claude Managed Agents (beta). `memorySyncIntervalMs: null` has the same effect in TypeScript, as does a negative `MemorySyncInterval` duration in Go. The worker then skips both downloading and syncing memory stores. A session that has stores attached still runs, but without them, while its system prompt goes on describing them to the agent. For that reason the setting suits only workers whose sessions never attach a store.

```python
EnvironmentWorker(client, environment_id=..., environment_key=..., workdir="/workspace", memory_sync_interval=None)
```